**Claude Tag prompt for a weekly metrics digest**

The Claude Tag digest prompt is a Slack message that schedules a recurring campaign report. Paste it in the channel where the numbers get discussed:

```text
@Claude every Monday at 9am Eastern, post last week's campaign metrics as a chart: signups by campaign, week-over-week change, and a two-line note on anything unusual.
```

It states the day, the time with its timezone, the period covered, the chart format, and the contents of the report. The channel needs a data warehouse connection such as BigQuery or Snowflake for the queries to run.